**Dropping only the IAM roles in a Terraform-managed EFS setup**

To revoke Anthropic's access to an Amazon S3 bucket without losing its contents, the Terraform plan should list nothing except `aws_iam_role` and `aws_iam_role_policy` resources. Verify that before answering `yes`, and anticipate `-target` warnings along the way. Applying the configuration afterward brings the roles back. For customer-owned storage in the Enterprise Frontier Safeguards (EFS) beta, this plan comes from the removal command in the Terraform file's header, executed from that file's folder using your original region and values.